A Claude Tag Slack channel has settings such as its instructions, model, reply mode and guest policy, and Anthropic's Terraform provider documents a separate nested schema named after each one. The attributes in those schemas are marked read-only. They sit under the `sources` attribute of the `anthropic_beta_claude_tag_slack_channel` resource, at the paths below. The provider is beta pre-release software.

```text
sources.guest_policy
sources.instructions
sources.model
sources.reply_mode
```